A build engineer's check script finds a real problem, prints a complaint, and exits with status 1. He expected that to count as a hard stop with the complaint passed to Claude, and wonders which number he should have returned.

Claude Code hooks, the scripts that run on Claude Code events, give meaning to their exit codes. The hook-development skill in Anthropic's plugin-dev toolkit lists them this way: `0` means success, and stdout is shown in the transcript; `2` means a blocking error, and stderr is fed back to Claude; any other code is a non-blocking error. His exit status of 1 falls in the last group, so it did not block. The fix is to write the message to stderr and exit with 2, as the skill's own examples do:

```bash
echo '{"decision": "deny", "reason": "Invalid tool name"}' >&2
exit 2
```